`cache_control` on an `mcp_toolset` is an optional object that configures a prompt caching cache breakpoint for that toolset. The `mcp_toolset` is the entry in the `tools` array through which the Claude Messages API's beta MCP connector configures the tools of one remote Model Context Protocol (MCP) server. The field sits at the top level of the toolset, next to the required `type` and `mcp_server_name` fields.